Dynamic Client Registration (DCR) is the OAuth 2.0 method in which an MCP host discovers the server's `registration_endpoint`, POSTs its metadata to register itself as a client, gets back a `client_id` and then runs the auth-code flow. The server's responsibilities match those of CIMD (Client ID Metadata Document), except that it runs a registration endpoint storing client records instead of fetching the `client_id` URL. Anthropic's `build-mcp-server` skill calls DCR a backward-compatibility fallback, since MCP spec 2025-11-25 demoted it to MAY.